Rotating a repository access token on a self-hosted Claude Managed Agents server doesn't require a separate, self-hosted method. Your server accepts the requests that Claude Managed Agents defines for GitHub access, and rotation is one of them. To see how a client attaches repositories and rotates tokens, look at the requests under Accessing GitHub (https://platform.claude.com/docs/en/managed-agents/github), which work on your server.